**`MessageParamContent` renamed in the Claude API C# SDK v13**

`MessageParamContent`, the v12 class that held a request message's `Content`, is called `MessageContentParam` in v13 of the `Anthropic` package (API version `2026-10-21`). The beta class follows the same pattern.

| v12 | v13 |
| --- | --- |
| `MessageParamContent` | `MessageContentParam` |
| `BetaMessageParamContent` | `BetaMessageContentParam` |

The same release limits `ClearAt` and `OutputConfig` to `BetaSystemMessageParam`, the class for a beta system message. The classes for beta user and assistant messages don't have either property.